Moving an existing `client.messages.create()` call into a Message Batch needs no new request format. Take the object that the call already receives, place it under `params`, and label the entry with an identifier in `custom_id`. Each such pair becomes one element of the `requests` array that the Anthropic TypeScript SDK passes to `client.messages.batches.create()` for batch processing on the Claude API.

```typescript
const batch = await client.messages.batches.create({
  requests: [
    {
      custom_id: "greeting-1",
      params: {
        model: "claude-opus-5-6",
        max_tokens: 1024,
        messages: [{ role: "user", content: "Hello, world" }]
      }
    },
    {
      custom_id: "greeting-2",
      params: {
        model: "claude-opus-5-6",
        max_tokens: 1024,
        messages: [{ role: "user", content: "Hi again, friend" }]
      }
    }
  ]
});
```